**I want a code reviewer agent in Claude Managed Agents that looks at files but doesn't get editing tools. What's the tool config?**

Use an allow-list: turn every tool in the agent toolset off by default, then switch on only the reading tools. In `agent_toolset_20260401`, `default_config` sets the baseline for all tools and `configs` overrides individual tools by name. For the Python SDK's beta `client.beta.agents.create` call:

```python
tools=[{"type": "agent_toolset_20260401",
        "default_config": {"enabled": False, "permission_policy": {"type": "auto"}},
        "configs": [{"name": n, "enabled": True} for n in ("read", "glob", "grep")]}],
```

With `"enabled": False` as the default, the reviewer has `read`, `glob` and `grep` from the toolset and nothing else. That suits a read-only specialist in a multiagent session, where all agents share one filesystem and each takes its tools from its own config.